**Q: I'm a user, not an admin. I installed a plugin myself from a marketplace my company doesn't provide. Where will its hooks actually run in Claude Desktop on 3P?**

It depends on how you installed it. For a plugin that you installed from another marketplace:

- Its hooks run in tasks and chats if you installed it outside **Code**.
- Its hooks run in Code sessions if you installed it for Claude Code.

Newer versions widen this. In local Code sessions in Claude Desktop 20.12914.0 or later, most plugins installed outside **Code** also run their hooks. That covers most such plugins rather than all of them, and it applies to local Code sessions. Hooks in chats need Claude Desktop 1.52386.0 or later.